Code that an agent executes in self-hosted Claude Managed Agents could read the events of other sessions in its environment, or post tool results into them, if its sandbox held the environment key. The role of the person who started the session wouldn't prevent it, since roles cover only requests sent with a caller's own token. The defense has two parts, both applied by the getting-started stack and the Kubernetes stack: no two sessions share a sandbox, and no sandbox that runs a session contains the environment key.